After finding a few cars that fit his budget, a retired teacher wants more than a name and a price. He would like to see what each car looks like, check how it is equipped, learn how safe it is and find out who is selling it.

With the CarGurus plugin for Claude, he can explore the listings that match his search, and those listings carry four kinds of material. High-quality photos show him the car, and full vehicle specifications describe it. Safety information addresses his question about how safe it is, while dealer details tell him about the seller. He first describes the new or used car he wants in plain language, then goes through the matching listings and reviews the photos, specifications, safety information and dealer details.